"Minor numbers never break anything" is the rule written on the wiki of a small team whose .NET app drafts real-estate listings with Claude. A new hire asks whether it holds for every dependency.

For the `Anthropic` package, the Anthropic C# SDK, it holds only in general. The package largely keeps to SemVer 2.0.0, the convention of numbering releases as major.minor.patch with incompatible changes reserved for major versions. Two kinds of backward-incompatible change may nevertheless appear in a minor version:

1. Changes to library internals that are technically public but were neither intended nor documented for outside use.
2. Changes not expected to have an impact on the vast majority of users in practice.

The team amends its wiki entry for this package: build only on documented parts of the SDK, which avoids the first exception, and run the listing tests on minor updates, which helps catch the second.